Jonas coordinates content for an architecture studio and keeps flipping between a chat with Claude and the browser tab where the team's project notes live. He would like to edit those notes by hand sometimes and have Claude help at other times, without leaving the conversation.

Claude's interactive connectors, which link Claude to outside tools, gained this ability on November 10, 2026. Starting that day, Anthropic said, they can open as full apps beside the conversation or in full screen. The tools it named as examples were Adobe, Atlassian, Box, and Notion.

If the studio's notes are in Notion, Jonas can open that app next to his chat or expand it to full screen. From there he has two options: work in the tool himself, or ask Claude to make changes with him.